**Attached folders in Cowork (Claude for Government)**

An attached folder is a local folder that a user adds to a Cowork session in Claude Desktop on Claude for Government. The entire folder becomes available to that session's sandbox, a local virtual machine, as a filesystem mount. Because it is a mount, any change Claude makes is written directly to the folder on disk.